# Worked Example: npm and git in the srt Windows Sandbox

A developer wants to run npm and git inside the Windows (alpha) sandbox of Anthropic Sandbox Runtime (`srt`). Her packages come from a private feed, and her network passes through a TLS-inspecting corporate proxy.

**Finding tools and configuration.** The install's profile grant makes the tool directories of her profile readable, among them `AppData\Roaming\npm` and `AppData\Local\Programs`, along with the configuration files that package managers read. Tools installed under the profile run, and npm, pip, NuGet, Maven, Gradle and git find her configuration, including the sign-in for the private feed. Her documents, desktop, downloads and projects remain unreadable, and the credential stores on srt's list are denied outright.

**Tuning the grant.** A directory missing from the readable list can be added with `profileInclude` (`--profile-include <path>`, repeatable). To keep an extra path unreadable she uses `profileExclude`:

```typescript
const r = await installWindowsSandboxAsync({
  srtWin,
  profileExclude: ['.myapp'],
})
```

`onProfileGrantStart` would give her the `windowsProfileGrantNotice()` line to display, `onProfileGrantProgress` would report progress, and `profileGrantTimeoutMs` defaults to 30 minutes. Had she chosen `skipProfileGrant: true` (`windows-install --skip-profile-grant`), sessions would still run, but nothing in the profile would be readable beyond `filesystem.allowRead`.

**Making HTTPS connections.** Node brings its own TLS stack, as do Python, Java and Go programs and the OpenSSL-built `curl` of msys2 or Git for Windows. These clients keep working in the sandbox and take their trust roots from environment variables. Git for Windows works too, because the git config that the sandbox injects contains `http.sslBackend=openssl`.

**Trusting the proxy.** Suppose the proxy's root certificate exists only in the Windows certificate store and her host does not terminate TLS itself. Git on OpenSSL reads a PEM bundle and not that store, so `GIT_SSL_CAINFO` must be set to a PEM bundle containing the root.